Iteration is key to getting good results from Claude, Anthropic's AI assistant. The practice is to treat the first response as a starting point and then refine it through conversation. Two common challenges are generic responses and the wrong tone, and both can be fixed by giving Claude more specific context about what is needed.